Model and `effort` are recorded together when a Claude API application's cost is profiled from its code. The record states which model the requests use, which effort level they run at, and whether either choice was ever swept against an eval, meaning tested across alternatives on the project's evaluation. It also notes whether the model sits a generation or two behind the current model in its tier, because moving up to the current one is a cost lever.